**Q: There seem to be two npm packages for writing MCP servers in TypeScript. Which one do I install?**

It depends on whether the project is new. According to the mcp-builder skill in Anthropic's anthropics/skills repository, the TypeScript SDK for MCP (Model Context Protocol) has two major versions, and you should pick one before writing code.

Version 2, published as `@modelcontextprotocol/server`, is the current stable release, and the skill says to use it for new servers. Version 1, published as `@modelcontextprotocol/sdk`, receives bug and security fixes only. The skill says to use v1 only when the project's `package.json` already depends on `@modelcontextprotocol/sdk`, or else to migrate such a project to v2.